**Quick check: editing an existing Zoom Phone alert setting is a PATCH on its ID, right?**

Right. `PATCH /phone/alert_settings/{alertSettingId}` updates an alert setting. It is one of 5 operations in the Alerts tag of the Zoom Phone API, as inventoried by the Phone reference in the Zoom plugin for Claude. Two operations act on the collection, where GET lists alert settings with a paging query and POST adds one. Three act on a single setting, getting its details, updating it or deleting it:

```
GET    /phone/alert_settings                   ListAlertSettingsWithPagingQuery
POST   /phone/alert_settings                   AddAnAlertSetting
GET    /phone/alert_settings/{alertSettingId}  GetAlertSettingDetails
PATCH  /phone/alert_settings/{alertSettingId}  UpdateAnAlertSetting
DELETE /phone/alert_settings/{alertSettingId}  DeleteAnAlertSetting
```